A furniture maker's prototype team stores drawings and spec sheets for Claude to review, while the customer-support team runs its own bot. Both use Claude Platform on AWS. The cloud administrator is asked to let the prototype tool reach its drawings and to keep the support bot out, and he wonders where that rule gets written.

It goes in an IAM policy. On Claude Platform on AWS, the cloud provider's IAM controls access to workspaces, and a policy can name a specific workspace to grant or deny access to it.

The workspace is the right thing to name because it is the isolation boundary for the Files API; files are not scoped to a user, conversation, or session. The administrator keeps the drawings in a dedicated workspace, grants the prototype tool access to it, and denies the support bot. Before relying on this separation, he reviews how access works on cloud platforms.